**Choosing between a general and a tailored summary prompt**

When the input could be any kind of document, a general guided prompt with broad categories such as parties, key terms and dates still applies. When every input is known to be, say, a sublease agreement and the wanted values are already clear, the prompt can name them directly, for instance property details, term and rent, and responsibilities. Claude then concentrates on the legal terms and concepts that matter most for that document type. The Claude Cookbook's August 2024 summarization guide, with `claude-sonnet-5-5` as its default model, calls the tailored version domain-specific guided summarization.